Three environment variables supply the credentials in the live-transcript example of the Zoom plugin's AI Companion Integration guide (anthropics/knowledge-work-plugins): `ZOOM_CLIENT_ID`, `ZOOM_CLIENT_SECRET` and `ZOOM_SECRET_TOKEN`. They fill the options `clientId`, `clientSecret` and `secretToken`, in that order. The object built from them is an `RTMSClient`, which comes from `@zoom/rtms` and is the client for RTMS, the SDK for streaming transcripts during a Zoom meeting.

```javascript
import { RTMSClient } from "@zoom/rtms";

const client = new RTMSClient({
  clientId: process.env.ZOOM_CLIENT_ID,
  clientSecret: process.env.ZOOM_CLIENT_SECRET,
  secretToken: process.env.ZOOM_SECRET_TOKEN
});
```